A customer support lead in Lisbon uses Claude to draft replies in Portuguese and English. A colleague suggests she watch for bias, and she shrugs it off because nothing in the drafts stereotypes anyone or takes a political side.

Her definition is too narrow. Anthropic describes bias in AI models as showing up in many ways. Stereotyping and political bias are the familiar forms, but bias can also be less direct: a model may default to certain types of answers or perspectives, or give better quality responses in specific languages.

Her review of Claude's drafts can therefore cover more than offensive content. She can set the Portuguese and English replies side by side to see whether one language gets weaker answers, and she can check whether the drafts keep falling back on the same kind of answer or viewpoint.